Marcus inherited his company's Claude admin duties last week. Events from Cowork on staff laptops arrive with tool arguments in them, and he can't tell whether his predecessor chose that in the admin settings or pushed it through device management.

A badge in Cowork monitoring, the OpenTelemetry export on Team and Enterprise plans, answers the first half. Under **Monitoring** in **Organization settings > Data and privacy**, the **Content capture** setting shows **Set by admin** once the organization has a saved selection of checkboxes. (Not every organization has the checkboxes yet.)

Marcus sees no badge, so nothing is saved. In that state the `otlpContentCapture` key, a managed configuration key deployed to each device, alone decides the content for the Cowork sessions that follow it, such as sessions running on the user's computer. His next stop is the device management tool, to read which categories the key lists.